A client sending events to a Claude Managed Agents session (beta) can state a version, list beta names and supply a workspace id through request headers. On the Claude API's Send Events endpoint, `POST /v1/sessions/{session_id}/events`, the version string goes in `anthropic-version`, the array of beta names in `anthropic-beta`, and the workspace id string in `anthropic-workspace-id`. All three are optional. A request through Claude Platform on AWS can include all of them:

```bash
-H 'anthropic-version: 2026-10-21' \
-H 'anthropic-beta: managed-agents-2026-04-01' \
-H "anthropic-workspace-id: $ANTHROPIC_AWS_WORKSPACE_ID" \
```